Preserved thinking's account rule has a mild outcome when it isn't met. Thinking blocks from Claude Fable 5.2, Claude Mythos 5.2, Claude Opus 5.6, Claude Sonnet 5.6, Claude Sonnet 5.5 and Claude Haiku 5.5 hold earlier reasoning that works only in the producing account or a linked one. Sent from any other account, they are dropped by the Claude API and left off the bill, and the drop doesn't make the request fail. Separately, the API can drop blocks that come from an account that isn't in good standing.